A cost accountant reviewing the plant's Claude for Manufacturing setup looks for standard cost among the protected figures and cannot find it. He also notices that shift times and export folders are plainly readable, and asks whether something was missed.

Nothing was missed. The plugin does not keep standard cost with the sensitive commercial rates, such as labor, burden and margin. Standard cost comes from the ERP, where plenty of internal people already see it.

The readable items are deliberate too. Everything else that the `onboarding` skill captures counts as a preference, not a secret: export paths, shift boundaries, vocabulary, the capability profile, templates, standards and clauses. Those live in the readable config profile.